Whether a new matter is logged as `threatened` or `active` in Anthropic's litigation-legal plugin (claude-for-legal repository) depends on how it reached the company. A `pre-suit-threat` or a `demand-letter` makes it `threatened`. A `complaint-served`, `subpoena` or `regulator-inquiry` makes it `active`. An `internal-report` starts as `threatened` by default and counts as `active` if a formal process has started. These arrival values are the `source` field, and the rule that turns them into `status` in the `_log.yaml` matter log is set out in the `/matter-intake` skill. Its sample row pairs them this way:

```yaml
  status: active
  stage: pleadings
  source: complaint-served
```